**We had a defect on a brand-new part and there are no earlier records. Is it true Claude for Manufacturing shouldn't call that a one-off?**

That's true. The plugin's shared guidance, "Absent is not zero, and stale is not current," says no prior history is not evidence of a one-off. A new part or a new process has nothing to recur against, so the skill is told to state that and not to report a first occurrence as an isolated one. A related rule covers any case with no prior records to check: the skill reports "no searchable history available." Staying silent would be read as "no recurrence," which is a much stronger claim than the evidence supports.